**Caching plus trimming, combined effect? Need one number for a budget slide.**

Use 88%, and label it as Anthropic's 20-issue triage agent job on Claude Sonnet 5. With prompt caching turned off, that job cost $3.36 USD a run. With prompt caching and input trimming both on, where input trimming means image resizing and tool search, it cost $0.42 USD a run at Claude Sonnet 5's list prices. The unrounded means give 87.5%, in case someone recomputes it. Most of the gap came from caching: with caching on and no trimming, the job already cost $0.57 USD, and trimming took off the remaining step to $0.42 USD. The number is a measurement of one triage workload, so present it with the model and job named.